"I only want the support leads looking up retention numbers, not rearranging our dashboards," says Dev, who administers tools for a fitness app. He has created a dedicated Amplitude user for Claude Tag's Amplitude connector, plans to use the **Sign in to Amplitude as Claude** route, and now has to pick a role for it.

The role matters because this route gives Claude Amplitude's MCP tools, which are served by Amplitude's hosted MCP server. Those tools can create and edit charts, dashboards, and cohorts as well as read them. Any member of a channel where the connector is on can ask Claude to use them.

In Amplitude, Dev should give the dedicated user the most limited role that covers what the channels need, deciding project by project. For channels that only read numbers, Viewer is an example of such a role.